A contractor project at an architecture firm has wrapped up, and the systems administrator is clearing out the special Claude Code rules made for that team. She assumes the cleanup has two steps: erase the rules, then edit the organization's ordered lineup of groups to take the team out.

A single call in the Claude API does both. The beta endpoint is Delete RBAC Group Claude Code Managed Settings:

```
DELETE /v1/organizations/claude_code/managed_settings/rbac_groups/{rbac_group_id}
```

She fills in `{rbac_group_id}` with the ID of the contractors' RBAC Group, meaning the group those members belong to. The call deletes that group's Claude Code managed settings and also removes the group from `rbac_group_order`, the organization's RBAC Group order. No separate edit of the order is needed. She can check the order afterward with `GET /v1/organizations/claude_code/managed_settings/configuration`, which retrieves the managed settings mode and the RBAC Group order.